**Troubleshooting: `cache_read_input_tokens` fell between two turns**

**Applies to:** conversations that use prompt caching on the Claude Messages API.

**Symptom:** `cache_read_input_tokens`, the count in the response's `usage` field of tokens read from the cache, is lower than it was on the previous turn. One of three things has usually happened.

**Cause 1: an earlier message changed.** A cache read requires the earlier messages to match exactly. Check whether your app edits the history before sending it again, and resend each earlier message just as you first sent it.

**Cause 2: more than five minutes passed between requests.** The clock starts at the beginning of the most recent request that used the cache, and the cache expires five minutes later. Claude's reply time counts against that window: a reply that takes four minutes leaves the user one minute to send the next message.

**Cause 3: one request added 20 or more content blocks.** The API searches for cached text only among the last 20 content blocks of the request. Each document is one block, and Claude's previous reply and the user's new question count as well. With 25 documents attached to one message, the previous turn's cached text lies too far back, and the API caches everything again.

**If the cause is still unclear:** use cache diagnostics on the Claude API. Add a `diagnostics` field to every request, holding the id of the previous response, or null on the first turn. In Python:

```python
diagnostics={"previous_message_id": previous_response.id}
```

The response then reports what changed since the previous request: the model, the system prompt, the tools or the messages.